**Standing responsibility in Claude Tag**

A standing responsibility is a job given to Claude Tag once that keeps applying afterward. For call transcripts, you send the instruction a single time in the project channel. From then on, whenever the call recorder posts a transcript, Claude reads it and answers in the thread of that post. The automatic pickup depends on the recorder including @Claude in its posts and on the channel's Respond automatically setting being on.